**Q: We're sketching out a device study with Anthropic's clinical-trial-protocol skill, and my team keeps asking what training they'll have to sit through. What does it put in the protocol?**

The training list in Section 10.8 of the skill, which lives in the anthropics/healthcare repository, has five items. All investigators and coordinators attend a site initiation meeting. Protocol training covers procedures, eligibility, endpoints and safety in detail. eCRF training teaches the electronic data capture system that holds the electronic case report forms. ICH-GCP (Good Clinical Practice) training is required for all study staff.

The last item matters for your study: training on administering the intervention, which the skill lists as applying especially to devices.